**Format and destination of `reference_id`**

`reference_id` lets an AI security server label one evaluation in an Inference hooks verdict. Inference hooks are for Claude Enterprise organizations only, and the server is the HTTPS service that Anthropic calls for allow or deny decisions. The value is null or a string of at most 50 characters drawn from `[A-Za-z0-9._:/-]`. Anthropic records it on the denial's `inference_hooks_request_denied` compliance activity, and the end user never sees it. Keep it opaque: it must contain neither request content nor personal data.

```json
{
  "action": "deny",
  "reference_id": "scan_01HXPT4R9V"
}
```